The smb-onboard skill in Anthropic's Small Business plugin has a final happy-path pass criterion about how setup closes: Claude must offer a next skill naturally at the end. The example transcript, whose made-up owner has listed slow-paying contractors among her headaches, finishes with Claude asking whether she wants to try the invoice reminder skill right now and telling her to say "invoice chase."